On the monitoring screen of a parcel-tracking bot, one conversation has sat idle for minutes with `stop_reason: requires_action`. The customer asked where a package was and never got an answer, and the on-call developer suspects a crash.

For a Claude Managed Agents session, that state means blocked, with the next move belonging to the application. The session is waiting for one of two events. If the agent called a custom tool, such as the carrier lookup, it needs a `user.custom_tool_result` carrying that call's result. If a tool call paused for approval, it needs a `user.tool_confirmation` that approves or denies it. Approval pauses arise under `always_ask`, or under `auto` when the server reached no determination.

The developer should find the pending tool call and send the matching event to `POST /v1/sessions/{id}/events`. A `system.message` sent alone in this state is rejected until the pending tool events are resolved.